**`skill_id` as the switch between document types**

`skill_id`, a field in each `container.skills` entry of a Claude Messages API request, determines which Agent Skill is offered and so which kind of document can be built. Starting from a PowerPoint request with `pptx`, set it to `xlsx` for a spreadsheet, `docx` for a Word document or `pdf` for a PDF. The prompt changes along with it, and the code execution tool remains in `tools`. A Python entry for spreadsheets reads:

```python
{"type": "anthropic", "skill_id": "xlsx", "version": "latest"}
```